An engineer maintains a tax-preparation assistant whose configuration lets the team pick among several Claude models. He needs to know which choices apply rules about reusing reasoning sent back from earlier turns, and whether those rules are still experimental.

The feature is preserved thinking, which decides whether a model can use a thinking block returned from a previous turn. It is stable on these model IDs:

- `claude-fable-5-2`
- `claude-mythos-5-2`
- `claude-fable-5-1`
- `claude-mythos-5-1`
- `claude-opus-5-6`
- `claude-opus-5-5`
- `claude-sonnet-5-6`
- `claude-sonnet-5-5`
- `claude-haiku-5-5`

When the assistant calls the Claude API with any of those nine, his code should send assistant turns back exactly as they were returned. The thinking blocks that the model can use remain in context, and they count as billed input.